After a cleanup that gathered scattered options into one YAML file, the server for a construction firm's permit-tracking agent no longer starts. The developer had skipped over the small labels beside some settings.

Those labels in the self-hosted Claude Managed Agents settings tables restrict where and when a setting can be used:

- **File only:** the setting has no environment variable, so it is set in the settings file.
- **Environment only:** the server doesn't start if the setting is in the file.
- **`bedrock` only, and similar labels:** the setting works only with that provider, store, or secret manager. Setting it while a different one is in use keeps the server from starting.

The developer should move any "Environment only" setting back out of the file, and remove settings labeled for a provider, store, or secret manager that the deployment doesn't use.